**Your own certificate system signed the tunnel's certificate, and its CA must change**

An organization that issued the server certificate for its Claude Enterprise MCP tunnel, and supplied that certificate at deployment, begins a certificate authority (CA) change by preparing: lining up an Owner, a terminal with OpenSSL 3 that reaches each install, and a free slot among the tunnel's two allowed CAs. Next it writes down the fingerprint of the CA being retired. That recording opens the procedure named "Replace the CA of your server certificate."